Custom roles add a second step to enabling Claude Science auto-review, the feature in which Claude checks its work after an analysis that ran code. An Enterprise organization that uses custom roles turns on **Auto-review** under **Claude Science in Claude** for the roles that need it. This is in addition to the organization-level setting, **Auto-review for Claude Science sessions**, which an Owner turns on. Auto-review isn't available to every Enterprise organization yet.